GitHub App installation tokens have limited access, and the `/user` endpoint is out of their reach. That matters when a workflow in agent/automation mode needs details about the authenticated user, since this is typically the only kind of workflow affected; interactive runs triggered by an @claude mention take the comment author's information instead. When the Claude Code GitHub Action (anthropics/claude-code-action) attempts that lookup with such a token, the result is the error "403 Resource not accessible by integration".